**Q: In design reviews someone always wants to know where a total came from. Can a reviewer trace the numbers in the table that the trade-study-report skill builds?**

They can. The scored comparison table from the trade-study-report skill in Claude for Manufacturing is laid out as options × criteria, weighted and ranked, and every score is cited to where it came from. Each cell shows its contribution, defined as normalized score × weight, beside the raw score, so a reader can see where a total came from without a calculator. The table also carries an explicit rank column, which saves the reader from inferring the order from the totals.